**Q: Where do skills go in the repo so Managed Agents picks them up?**

Put them in `.claude/skills/` at the repository root. That is the only place Claude Managed Agents (beta `managed-agents-2026-04-01`) looks when a session mounts a GitHub repository. Give each skill its own directory, with a `SKILL.md` file at the top level of that directory:

```
your-repo/
└── .claude/
    └── skills/
        ├── cookbook-audit/
        │   └── SKILL.md
        └── another-skill/
            └── SKILL.md
```

Claude Code uses the same convention, so a repository already laid out for Claude Code skills matches what the scanner expects. The scan runs at session start and only on Anthropic-hosted `anthropic_cloud` environments; self-hosted sandboxes don't clone GitHub repositories.